# Code review: a site allowlist for the built-in browser in Claude Desktop on 3P

**Goal of the change:** let Claude open only `docs.example.com` and a wiki, including the wiki's subdomains, in the built-in browser of Claude Desktop on third-party (3P).

Submitted:

```json
{
  "builtinBrowserEnabled": true,
  "builtinBrowserAllowedDomains": ["docs.example.com", "*.wiki.example.com", "*.github.io"]
}
```

**Comment 1: the policy is missing.** With `builtinBrowserDefaultDomainPolicy` unset or `allow`, Claude can open every site except those in `builtinBrowserBlockedDomains`. An allowlist needs the value `block`.

**Comment 2: the wiki's bare domain isn't covered.** A `*.` wildcard matches every subdomain but misses `wiki.example.com` itself, so list both. A plain hostname adds only its `www.` form.

**Comment 3: `*.github.io` does nothing.** The app ignores a wildcard on a public suffix in `builtinBrowserAllowedDomains`. If such a site is needed, give its own hostname.

Revised, in the JSON form that a bootstrap server and the Linux managed file use:

```json
{
  "builtinBrowserEnabled": true,
  "builtinBrowserDefaultDomainPolicy": "block",
  "builtinBrowserAllowedDomains": ["docs.example.com", "wiki.example.com", "*.wiki.example.com"]
}
```

**Comment 4: check for frames.** If either site embeds a video player or a sign-in form from another site, add that site as well. Under `block`, a frame from an unlisted site doesn't load.

**Comment 5: what this list can't change.** A site that Anthropic's site safety check blocks remains closed to Claude even when it is on the allowed list. In version 19.9903.0 and later, an entry in `builtinBrowserBlockedDomains` also wins over an allowed entry. Neither the policy nor its lists apply to `localhost` or other loopback addresses.